# Questions and answers: fallback models and preserved thinking on the Claude API

These answers are for harnesses that replay `thinking` blocks and sometimes send a conversation to a second Claude model. Two checks run on a replayed block. The *model check* asks whether the current model reads blocks from the model that produced it. The *prefix check* asks whether the preceding conversation is unchanged.

**Our logs show `model_binding_mismatch` after every fallback. Is that a bug?**
No. Those entries come from the model check, are expected after a switch, and are unbilled. A harness problem shows up as `prefix_binding_mismatch`.

**Primary and fallback have different `system` prompts. What do we send?**
Keep each model's last version of `system` and `tools`. The arrangement still fails when one model prefix-checks blocks that the other produced, so send `prefix_mismatch_behavior` as `"drop_block"` on that model's requests.

**What if we don't use `adaptive` thinking?**
`"drop_block"` depends on it. Without it, give both models one shared `system` and `tools`, and delete all earlier thinking a single time.

**We catch the 400, remove thinking blocks and retry. Why does the next turn fail too?**
The removal was never recorded, so the stored history still holds the refused blocks and sends them again. That repeats each turn until the conversation ends. Make the strip deterministic and persist it.

**Can we leave `prefix_mismatch_behavior` out and take the default?**
Not in production. There is no single default, because it differs across models and surfaces. An unset field can mean the mismatch is only noted as `thinking_mismatch_allowed`, and a subsequent request can get a 400 instead. Set the field and monitor the entries or the 400s.